# Five mistaken assumptions about `ant apply`

The `ant` CLI's `ant apply` command (version 1.30.0 or later) manages Claude API resources from files. Newcomers can misread several of its rules.

**"The lockfile is generated output, so it belongs in `.gitignore`."** Commit `claude-lock.json`. It is how a later run, local or in CI, locates resources that already exist instead of creating them again.

**"The lockfile always ends up at the repository root."** The first run writes it to the directory the command was started from. Start it from the root.

**"Prose in a Markdown resource file is just a comment."** It is sent as the kind's text field. An agent receives it as `system`, and an environment or memory store receives it as `description`. In a deployment it becomes the message that opens each session:

```markdown
---
name: Nightly review
agent: ../agents/reviewer.md
environment_id: ../environments/cloud.yaml
resources:
  - path: ../memory_stores/review-notes.yaml
    access: read_write
schedule:
  type: cron
  expression: "0 3 * * *"
  timezone: America/Los_Angeles
---

Review any open pull requests. Start with the oldest.
```

This file lives in `deployments/`, and its frontmatter is the request body. A vault has no text field at all, so its Markdown file is refused if it contains prose.

**"Each kind has one permitted format."** YAML, JSON, and Markdown all work for any resource other than a skill.

**"Only file edits are detected."** The lockfile's `hash` fingerprints what was last sent and exposes edited files, but outside edits are checked too. Agents and skills are checked by comparing the recorded version with the current one. Every other kind is checked through the `updated_at` timestamp stored in `stamp`.